**Sorting and summing without spending model tokens**

Adding up revenue figures or dropping unwanted rows consumes no model tokens when a script does it. Overhead falls further when one script run makes many tool calls that would otherwise each need their own model turn. The combined effect is sizable: direct calls to 10 tools use about 10 times as many tokens as scripted calls that hand back only a summary. On the Claude API, this way of working is programmatic tool calling, in which Claude writes code that invokes tools inside the code execution container, with `code_execution_20260120` as the minimum tool version.